**Getting a baseline comparison for a case that continues a conversation**

A Claude Code plugin eval case can continue an earlier conversation stored in the file named by `context.history_file`. When `claude plugin eval` is pointed at a path like `.` instead of an installed plugin's name, such a case skips the no-plugin runs by default, because the recording is presumed to show the plugin's influence already. The affected cases are listed on stderr in a `single-arm (no Δ)` notice. An author who wants the resumed turn scored both with the plugin and without it passes `--ablation with-without`.